**Adding an MCP server without hosting it in Claude Desktop on 3P**

An administrator who wants to give users a connector without deploying a server or installing extra software can rely on the MCP servers bundled with Claude Desktop on third-party (3P) deployments. The app carries its own copy of each of these servers and runs it once a `managedMcpServers` entry switches it on. These bundled servers are called built-in connectors, and the configuration entry is what activates them.